**A variable in the shell profile keeps a command from appearing**

Dmitri, a site reliability engineer, set `DISABLE_TELEMETRY` in his shell profile long ago and forgot about it. Claude Code is updated, his settings files are clean, and yet the command that opens pull requests never appears.

`/ship` can be missing from a Claude Code session that skips feature-flag fetching. What to do depends on the kind of session:

- On a third-party provider, or in a Claude apps gateway session, `/ship` needs Claude Code v2.1.331 or later.
- In every other session, unset any variable that switches fetching off. `DISABLE_TELEMETRY` is one such variable.

Dmitri uses neither a third-party provider nor a Claude apps gateway, so the second case is his. He unsets `DISABLE_TELEMETRY` and looks for any other variable that turns off feature-flag fetching.